**Q: I assumed Extuitive's Lena plugin only creates new things, and that I'd still have to open Ads Manager to change existing campaigns or check my setup. Correct?**

That's mistaken. Lena's Claude marketplace listing says you can list and update campaigns, ad sets and ads on Meta without opening Ads Manager, Meta's own interface for running ads. The same goes for managing audiences and for checking ad identities and account setup. Updating existing objects is part of what the listing calls Meta ops and performance, and one of its sample prompts shows such a change: "Pause the ad sets with CPA above $40." CPA there means cost per acquisition or action.